**Our agent builds CSV exports inside a Claude Managed Agents session. Can we delete the session to tidy up and fetch the CSVs next week?**

They won't be there next week. Files produced by a Claude Managed Agents (beta) session are scoped to it, and deleting the session permanently destroys them together with its filesystem. Download the CSVs before you delete. Check the session's file list first and confirm that every export you expect appears in it. A file written at the end of the last turn can need a few seconds after the session goes `idle` to be listed, so a download that starts the moment the status changes may miss it. Files you uploaded through the Files API are a different case and survive the deletion.